# Opening and sizing a pane in a Claude Code mod

A mod is a Claude Code plugin whose JavaScript code can draw its own interface. One place it can draw is a pane, which is a sidebar beside the transcript in a wide fullscreen terminal and a framed region above the prompt otherwise.

The mod names its pane with an `id` of its own choosing and uses that name to open and close it:

```javascript
await $.ui.open({ id: 'hello-tabs', title: 'Hello tabs', focus: true })
await $.ui.close({ id: 'hello-tabs' })
```

The mod's `ui.render` hook, which Claude Code runs when it is about to draw, checks for the same `id`. Should another mod already have a pane open under that `id`, `$.ui.open` rejects.

Every other field is optional. `title` labels the pane's tab when more than one pane is open, `focus` requests keyboard focus, and `closeOnEscape` makes Esc close the pane. `holdToasts` delays toast notifications in the terminal, while `rows`, `columns` and `placement` concern size.

`rows` asks for a height when the pane sits above the prompt, and the default is a third of the space. `columns` asks for a width when the pane sits beside the transcript, up to 45% of the terminal's width. The user's choice outranks `columns`: after the user has resized a pane beside the transcript, in this session or an earlier one, panes open there at that width, still within the 45% limit. The VS Code extension ignores `rows` and `columns` and sizes the pane itself.

For the whole terminal plus keyboard focus in fullscreen rendering, a mod passes `placement: 'full'`. That value needs Claude Code v2.1.334 or later, and the call must respond to the user's command, prompt, or button press.